`/pair-brief` is a slash command in the FXMacroData plugin for Claude that gives a macro view of an FX pair, meaning two currencies quoted against each other in foreign exchange. The view covers four elements: the rate differential, the inflation gap, spot and upcoming event risk. It is one of six slash commands shown on the plugin's Claude marketplace listing.